**Measuring compliance in protocols drafted with the clinical-trial-protocol skill**

The clinical-trial-protocol skill, a Claude Code skill in Anthropic's GitHub repository anthropics/healthcare, drafts preliminary clinical trial protocols for drugs and medical devices. Its third step, described in `references/03-protocol-intervention.md`, has Claude write Section 6.5, Study Intervention Compliance, with a target length of 30 lines. Compliance here means how closely a participant follows the assigned treatment.

Monitoring methods depend on the kind of intervention. Oral medications are tracked by counting returned pills, by a diary that the participant fills in daily, and by pharmacy dispensing records. IV or injectable products are given in clinic under direct observation, with infusion logs. Devices are followed through device interrogation (if applicable), a device diary and follow-up assessments. The skill also lists a review of pharmacy records and tracking in the Interactive Web Response System (IWRS).

Where a calculation applies, the skill supplies two formulas:

- General: (Actual doses taken / Expected doses) × 100%
- Continuous dosing: (Days with medication taken / Total days in period) × 100%

Compliance of at least 80% is typically expected, and the same figure defines the per-protocol population as participants with ≥80% compliance.

The drafted protocol calls for compliance to be recorded at every visit and reviewed with the participant, and for the reasons behind any non-compliance to be written down. A shortfall leads first to a conversation: the investigator discusses it with the participant, assesses the barriers, and offers education and support. Study discontinuation under Section 7 is considered if the non-compliance persists.